# Choosing a short Claude Academy course as a developer

Claude Academy has several developer courses that take 1.5 hr or less. Pick by topic, then check whether the course lists a quiz and a completion badge.

**You want to learn Claude Code.** Two courses carry its name. "Claude Code 101" is in the "Start your journey" group and has 12 lessons over 1.5 hr. "Claude Code in action" is in "Learn the products" and has 9 lessons over 1 hr. Both come with one quiz and a badge.

**You want to learn the Model Context Protocol (MCP).** "Learn the products" offers a pair: "Introduction to Model Context Protocol" (10 lessons, 1 hr) and "Model Context Protocol: Advanced topics" (11 lessons, 1.5 hr). Each has one quiz and a badge.

**You want subagents or agent skills.** "Introduction to subagents" is 4 lessons in 45 min, and "Introduction to agent skills" is 6 lessons in 1 hr. These also belong to "Learn the products", but neither lists a quiz or a completion badge, so choose another course if a badge is the goal.

**You want tool use or evals.** Look under "Build with the API". "Tool use with the Messages API" has 9 lessons and takes 1.5 hr. "Introduction to evals" has 4 lessons and takes 1 hr. One quiz and a completion badge come with each.

With only an hour free and a badge wanted, three of the courses above fit from "Learn the products" and "Build with the API": "Claude Code in action", "Introduction to Model Context Protocol" and "Introduction to evals".